**Why `claude -p` and Agent SDK runs follow the gateway policy**

A `claude -p` run or an Agent SDK session can go through an organization's Claude apps gateway, with gateway policy applied, without its own sign-in. This happens when the developer signed in to the gateway before the session started and the session reads the credentials that sign-in stored. Whether two Claude Code sessions share those credentials depends on two things: the operating system account and the `CLAUDE_CONFIG_DIR` directory.